# `auto_approval` Compared with `decision` in Claude API Spend Limit Increase Requests

The Claude API records how a spend limit increase request was resolved with the type `SpendLimitIncreaseRequestResolution`. This type is a union, meaning that a value has one of two forms: `SpendLimitIncreaseRequestDecisionResolution` or `SpendLimitIncreaseRequestAutoApprovalResolution`.

| How the request was resolved | Resolution |
|---|---|
| Approved automatically under the organization's auto-approval setting | `auto_approval` |
| An approve or deny call to the API | `decision` |
| An admin's action in claude.ai | `decision` |
| An action by Anthropic | `decision` |

Only one route leads to `auto_approval`, and it is always an approval. The value `decision` is the broader of the two, because it applies to every other resolution. It covers denials as well as approvals, and it is not limited to calls made through the API.

The question of how a request was resolved is kept apart from the question of who took part, which two other types answer:

- `SpendLimitIncreaseRequestActor` identifies who submitted the increase request.
- `SpendLimitIncreaseRequestResolvedBy` identifies who approved or denied it.

These two types are unions as well, and they share the same pair of alternatives. Each holds either a `SpendLimitUserActor` or a `SpendLimitScopedAPIKeyActor`. They differ in the role that they describe: the first names the submitter, and the second names the resolver.